Devon, a product manager, asks Claude in a busy Slack channel to summarize an email thread from his inbox. He'd like to read the summary himself before twenty teammates do.

Claude Tag offers this through the private prompt it shows before using personal connectors, the tools on Devon's own claude.ai account. The two ways to say yes differ in what Claude holds back:

- **Allow with review** makes Claude hold every result and show it to Devon before anything posts.
- **Allow** makes Claude check each result for private or sensitive content, hold only what the check flags, and post the rest directly.

For this request Devon chooses **Allow with review**. Claude shows him the summary, and once he approves the held result, Claude posts it in the thread where he asked.